"Monitor chats closely when using this feature" is an instruction that Anthropic gives because a user's data may be put at risk. The source of the risk is internet access, which Claude receives in order to create and analyze files. The warning appears in Anthropic's post of September 9, 2025 and applies to file creation, the Claude feature for making and editing spreadsheets, documents, slide decks and PDFs.